**A new manager facing a blank prompt box**

Jamal was promoted to sales manager at a printing company last month. He has his deal export in a folder and Claude Cowork pointed at it, but he is unsure how to ask for something he can bring to Monday's meeting.

Claude Academy offers a sample pipeline review prompt to copy into Claude Cowork:

```
Score each open opp in this week's pipeline on stage hygiene, whether there's a real next step, and how long it's sat in stage. Flag the at-risk deals and say why in one line each, then write the manager-ready review doc for our Monday pipeline meeting.
```

"Opp" means opportunity, an open deal. The prompt names the scoring criteria, limits each explanation to a line, and asks for the write-up alongside the data. It works with or without the Sales plugin.